# Decision guide: first Agent Proxy key or replacement key?

An Agent Proxy key for Claude Code's self-hosted Agent Proxy (public beta) is issued per self-hosted environment on claude.ai. Two preparation steps depend on whether the environment has had a key before.

## If this is the environment's first key

**Update the runners before anything else.** All of them need Claude Code v2.1.352 or later, and that includes runners you never intend to point at the proxy. As soon as a key exists, a runner that started on an outdated version can fail new sessions with `Required update to continue`, and sessions already running on it can fail as well.

The update has three stages: prepare the runners for it, update Claude Code, then deal with each runner that is still running.

| Runner | Action |
| :- | :- |
| On-demand runner | Stop it |
| Any other running runner | Replace it |

Either action interrupts that runner's sessions, so unpushed work can be lost.

**Create the empty key file** on the proxy's VM before you issue the key:

```bash
sudo install -m 600 -o agent-proxy -g agent-proxy /dev/null /etc/agent-proxy/agent-proxy-key
```

## If you are replacing a key

Do not run the `install` command above. On a file that already exists, it wipes the contents. Every key has a lifetime that you set when issuing it, and the replacement should happen before that lifetime ends.

## Where the key is issued

Open **Organization settings > Cloud environments**, select the self-hosted environment, switch to its **Configuration** tab, and click **Issue agent proxy key** under **Agent proxy keys**. The dialog asks for a label and a lifetime. Because the key is displayed only once, have a no-echo prompt already waiting on the VM to write it to the key file, and enter it immediately. Ignore the next steps that the dialog offers, and never print the key file.